**`content.find(...)` as a guard when editing a skill script**

`content.find(...)` is how the Claude Cookbook's custom skills notebook locates the spot to insert text into a Python script of a custom skill for Claude. The notebook writes the file only when the result is not `-1`. Otherwise it warns that the file structure may have changed and leaves the script unmodified. Below, `marker` stands for the text that ends the script's `BENCHMARKS` dictionary, and `healthcare_benchmarks` is the text being inserted.

```python
insert_pos = content.find(marker)
if insert_pos != -1:
    new_content = content[:insert_pos] + healthcare_benchmarks + content[insert_pos:]
    with open(interpret_file_path, "w") as f:
        f.write(new_content)
else:
    print("The file structure may have changed.")
```